Owen supports users of a tool server he wrote, and their bug reports come from many old builds. One user cannot see tool titles, another stays disconnected after a drop, and a third finds that variables in the configuration are not expanded.

Claude Code added these capabilities for MCP servers, which supply it with tools and resources, over several 1.0 releases:

- 1.0.18 added a detailed server tools display in `/mcp` and auto-reconnection for MCP SSE connections on disconnect.
- 1.0.44 supported `resource_link` tool results and displayed tool annotations and tool titles in the `/mcp` view.
- 1.0.48 added variable expansion in MCP server configuration.
- 1.0.52 added support for MCP server instructions.

Owen can match each report to a release: titles arrived in 1.0.44, SSE reconnection in 1.0.18, and variable expansion in 1.0.48.